A logistics dashboard in Java uses Claude for several features through one shared client. One of them, a nightly route commentary, has to process its incoming text on a small set of four threads that the team manages. Every other feature should keep its current behavior.

The Anthropic Java SDK lets a single asynchronous stream use its own `Executor`, the standard Java interface for running tasks on threads. Async streaming normally relies on a dedicated per-client cached thread pool. Passing an executor as the second argument to `subscribe()` selects a different one for that call:

```java
import java.util.concurrent.Executor;
import java.util.concurrent.Executors;

Executor executor = Executors.newFixedThreadPool(4);
client.async().messages().createStreaming(params).subscribe(
    chunk -> IO.println(chunk), executor
);
```

The first argument is the handler for each chunk of the response. To change the executor for the whole client, the builder's `streamHandlerExecutor` method is the tool to use. `IO.println` becomes `System.out.println` before JDK 25.